**Q: I edited my Terraform-compatible config and want the changes live. Which Turf command do I use in Claude Code?**

Type this:

```
/turf:up
```

In the Turf plugin, an infrastructure-as-code tool built on OpenTofu, `/turf:up` deploys or updates the infrastructure in a configuration directory, the folder that holds your configuration. The same command covers both a deployment and a later update, so it fits your edited config. It runs only when you type `/turf:up`. Keep the plugin's default approval rule in mind: Claude applies a low-risk plan itself, and it asks you before any other plan. You can change that rule through your AGENTS.md or CLAUDE.md file.